To keep her queue short, infrastructure engineer Wei Ling lets patch-level updates from a dependency bot merge on their own once checks pass. One of those pull requests on github.com has a failing check, and Claude hasn't picked it up, although it started on a different pull request from the same bot.

When PR Steward, a Claude Code feature, doesn't start by itself on a bot's pull request, auto-merge being on is one of the causes to check. PR Steward treats pull requests from bots with auto-merge on as a case of their own, so Wei Ling should see whether it is on for this one.

She should also rule out neighboring causes: the bot must be listed in the `steward:` block of `.claude/skills/steward/SKILL.md`, and a check must have failed within 24 hours after the last open, reopen, ready-for-review change, or push.